Ashok Shenoy, Vice President of Portfolio Development at Ricoh USA, was quoted in Anthropic's August 23, 2023 announcement of Claude 2 on Amazon Bedrock. Shenoy said: "We wanted to integrate a large language model that could produce high-quality training datasets while preserving data integrity and customer security. We selected Claude 2 on Amazon Bedrock for its proficiency in generating this data, as well as its adherence to stringent standards including HIPAA and SOC II."